A freelance programmer is building an application for Fastly Compute and wants to run it on his own machine while he develops it. He asks which local runners his coding agent can be taught about.

The Fastly Agent Toolkit, Fastly's plugin in the Claude plugin marketplace, has skills for two tools that run Compute applications locally. Viceroy provides local WASM-based Compute execution and testing for Rust projects. Fastlike provides Go-based local Compute execution. Each tool has its own skill, and skills are installed individually to suit the workflow. If his project is in Rust, Fastly's listing gives adding the `falco` and `viceroy` skills as its example. One prompt the listing suggests is "Set up a local Viceroy dev server for this Compute app".